**Q: I assume the backlink audit skill in the Ahrefs Skills - Automations.app plugin looks at referring domains too, not only individual links. Correct?**

Correct. The skill, ahrefs-backlink-audit, audits both Ahrefs backlinks and referring domains, meaning the sites those links come from. The plugin's listing in the Claude marketplace names three things it checks them for: relevance, recent changes and source quality. So an audit considers whether the links and domains are relevant, what has shifted lately, and how good the linking sources are. It is one of twelve read-only Agent Skills in the plugin for Ahrefs SEO research.